To monitor, debug and improve a connector after it is listed, an owner needs to see how it behaves wherever people use Claude. For connectors published in Claude's directory, Anthropic supplies a dashboard that reports performance across Claude product surfaces. This is the Claude connector observability dashboard, announced on June 8, 2026 as a public beta for owners of connectors built on the Model Context Protocol (MCP).